On the eval for a travel-itinerary assistant built on the Claude API, a strong model failed at low effort and then passed at medium. The developer wonders whether the next smaller model, given more effort, might do the job for less.

That comparison has a place in an eval-driven cost search over Claude model tiers and effort levels, where it is called an overlap probe. After a fail and then a pass on tier k, the passing cell is the incumbent with cost c*. Cells of tier k-1 may still be probed, provided their projected cost is under c*. The overlap sets the smaller model working hard against the smarter model barely trying, and it is the only place where the walk branches. The developer projects the cost of the smaller tier's cells and leaves unrun any that land above c*.